**Does anything from my Claude Desktop MCP server config get sent to the remote host in an SSH session? I keep a token in there.**

Yes, part of it does. In an SSH session, where Claude Code runs on a remote machine, Claude Desktop sends two things from `claude_desktop_config.json` for each MCP server: the server's arguments, and its environment variables whose names start with `MCP_`. Both go to the remote machine unchanged.

If your token is passed as an argument, or sits in a variable with the `MCP_` prefix, the remote machine receives it as written. Keep secrets out of those arguments and variables unless you trust that machine with them.